**Worked example: placing middleware around refusal fallback in the Anthropic SDK**

A team sends requests through the beta messages interface from two services: a Go service calling `client.Beta.Messages` and a Java service calling `client.beta().messages()`. (C# uses the same name as Go, PHP uses `$client->beta->messages`, and Python uses `client.beta.messages`.) They register the SDK's built-in refusal-fallback middleware, which resends a request to a fallback model when Claude declines it with `stop_reason: "refusal"`.

They also have two middleware of their own, a logger and a timer. Middleware is code that runs around each request, with "before" code on the way out and "after" code on the way back. It executes in registration order, each layer wrapping the next. The team registers:

1. Logger
2. Refusal fallback
3. Timer

**Tracing a declined, non-streaming request.** The original request passes the logger, the refusal-fallback middleware and the timer before reaching the HTTP client. The refusal comes back through the timer to the refusal-fallback middleware, which issues a second request to the fallback model. Only middleware registered after refusal fallback handles that second request. The timer runs on it, and the logger does not. As the first-registered middleware, the logger runs its "after" code last.

**Changing the outcome.** Suppose the team wants a log line for the request to the fallback model. Registering the logger behind the refusal-fallback middleware achieves that.

**Repeating the trace with streaming.** The second request is not guaranteed. On a streaming request the middleware may pass the refusal up to the application with no resend, even with an untried fallback model remaining, so both services keep a code path for refusals.